**Q: Our Claude Code traffic goes through an internal LLM proxy. How do I keep it working once we restrict providers?**

Two changes are needed in Claude Code's managed settings. First, add `"customEndpoint"` to `allowedProviders`, the list of services a managed machine may reach Claude through (available in Claude Code v2.1.285 or later). That value is how you allow an LLM gateway or proxy:

```json
{
  "allowedProviders": ["anthropic", "customEndpoint"]
}
```

Second, set the gateway's URL in the managed `env` block, and make sure that block sits in the same managed source as the `allowedProviders` list. The list entry and the managed URL go together, so add both when you roll out the restriction.